**Decision guide: does the PaperOffice plugin for Claude cover this task?**

The PaperOffice plugin in the Claude marketplace lets Claude work on documents in a company's PaperOffice account. This guide matches common needs to the functions and sample requests that PaperOffice lists.

**If new invoices need approval:** Claude can start workflows. PaperOffice's own sample wording is "Start our approval workflow for the new invoices." Sending documents to human review is a listed function too.

**If a contract needs a signature:** Claude can request the e-signature, and its role is to send that request. Signing remains a person's act, completed by the signer on the signing page with an SMS code.

**If a document needs a legal hold:** placing legal holds is among the plugin's actions.

**If a file needs changing:** the plugin covers translation along with converting, merging and compressing PDFs. It also redacts personal data, which PaperOffice illustrates with "Redact the personal data in these HR files before I share them."

**If you want the overall picture:** Claude can retrieve overviews of document volumes, due dates, finances and audit findings. One of PaperOffice's sample questions concerns due dates: "Which supplier invoices are due this month?"

**If contact or tax details need checking:** validation is available for four kinds of data, namely VAT IDs, addresses, email addresses and phone numbers.

**If the answer is inside a document:** PaperOffice suggests requests such as finding a lease agreement and giving its last day for notice, or checking a delivery note against the order.